**Is `claude-opus-5-5` allowed behind a Fable 5.2 request?**

No. `claude-opus-5-5` may take over a refusal from Claude Opus 5.6, alongside `claude-opus-5` and `claude-opus-4-8`, but it is not among the models that Claude Fable 5.2 permits. For Claude Fable 5.2, the corresponding third option is `claude-fable-5-1`, again joined by `claude-opus-5` and `claude-opus-4-8`. The reverse also holds: `claude-fable-5-1` doesn't qualify for Claude Opus 5.6. These sets of three are the permitted fallback models, which `fallbacks` list entries and credit-token retries on Claude Platform must come from.